**The MCP provider wants IDs along with my workload authorization grant issuer. I run multiagent sessions in Claude Managed Agents and keep adding agents. What do I give them?**

With workload authorization grants, the by-request Claude API beta that lets agents call an OAuth-protected MCP server as themselves, the authorization server may need two kinds of ID besides the issuer URL that identifies your organization.

If it asks for agent IDs, include every agent that calls the server in a multiagent session. An inline agent uses the identity of the session's agent, so that agent's ID is the relevant one.

If it asks for a workspace ID, supply the ID of the workspace where the sessions run. That ID covers every current and future agent in the workspace, including the ones you add later.